Orla, found at orla.finance, is a bookkeeping service. It describes its users as people and small businesses whose money lives in more than one place, and it names those places as banks, cards, cash, crypto wallets and exchanges, along with invoices going out and bills coming in. Orla has a connector in the Claude marketplace, and its listing states that a free account is enough to connect.